A building-supply distributor confirms deliveries by text message and still sends order sheets by fax. Its finance developer wants one dashboard that shows text conversations, sends faxes and totals the charges for every depot, each a Zoom sub account.

Zoom's classic OAuth scope `phone:master` grants an app permission to view and manage all sub accounts' Zoom Phone information, and messaging and fax are part of that. The scopes reference in the partner-built Zoom plugin for Claude (anthropics/knowledge-work-plugins) lists these associated APIs:

- Text messages: "Get user's SMS sessions", "Get SMS session details", "Sync SMS by session ID"
- Campaigns: "List opt statuses of phone numbers assigned to SMS campaign", "Update opt statuses of phone numbers assigned to SMS campaign"
- Fax: "Upload fax file", "Send fax"
- Costs: "Get fax charges usage report", "Get SMS/MMS charges usage report"